If a secondary prior-art reference has to supply a missing element of a patent claim, a motivation to combine is needed under *KSR Int'l Co. v. Teleflex Inc.*, 550 U.S. 398 (2007), and the mapping is labeled `obviousness-combination`. If one reference alone contains all of the elements, arranged as claimed, the label is `anticipation`, with *Net MoneyIN, Inc. v. VeriSign, Inc.*, 545 F.3d 1359 (Fed. Cir. 2008) as authority. Both definitions belong to the invalidity charts of the `/claim-chart` skill in Anthropic's litigation-legal plugin.